Anthropic's Legal / Copyright Agent is the addressee for mailed notices alleging that a Claude user is infringing copyright. The address is:

Anthropic PBC
548 Market Street
PMB 90375
San Francisco, CA 94104-5401
Attn: Legal / Copyright Agent

The phone number listed with it is (415) 326-6303. Notices can also be submitted through a form instead of by mail.